**BM25**

BM25, short for Best Match 25, is a popular algorithm for lexical search in RAG (retrieval-augmented generation) systems. Lexical search means classic text search that finds exact term matches. In Claude Academy's course "Building with the Claude API", BM25 is paired with semantic search, the embedding-based method, so that the pipeline catches exact term matches that semantic search might miss.